**How much of an EFS Google Cloud setup can be scripted**

A team that wants to script customer-owned storage for Enterprise Frontier Safeguards (a Claude Platform beta) can make API calls for the first and last parts on Google Cloud Storage: registering the bucket and activating it. Between those calls, someone still downloads the Terraform file from the Claude Console, and the file gets applied. That sequence is the Admin API method. A team that doesn't need scripting can download the file, apply it and test the outcome, which is the Claude Console method.